Years of outages at a hotel booking service are scattered across alert threads, pager logs and postmortem documents. Kwame, the senior reliability engineer, knows they hold the team's real procedures but has no time to turn them into written guides.

Anthropic's On-Call Kit avoids writing playbooks from scratch. Its setup reads the team's past incidents, meaning alert threads, pager history and postmortems, and drafts playbooks from what the team actually did. The team then reviews and corrects the drafts.

To help with that review, every mined playbook claim carries a provenance tag, an annotation saying how many incidents support it. An example tag reads:

```
(seen 2×, unverified)
```

When Kwame goes through a draft, the tag beside each claim tells him how many past incidents stand behind it, which he can use in deciding what to keep or correct.